**Checking that an effort setting took hold**

Priya runs a small translation agency's backend. She asked one agent to work harder per call, and the create call raised no error, but she wants proof that the setting was applied.

In Claude Managed Agents (beta header `managed-agents-2026-04-01`), the response from `client.beta.agents.create` echoes the resolved model configuration, including fields she left out. An agent created with `effort` set to `high` shows `high`, and one created without it shows the model's default effort.

```python
agent = client.beta.agents.create(
    name="reviewer",
    model={"id": "claude-sonnet-5-5", "effort": "high"},
    system="You review translations.",
    betas=["managed-agents-2026-04-01"],
)
effort = getattr(agent.model, "effort", None)
print(effort and effort.type)
```

If this prints `None`, her organization's beta header doesn't carry the feature yet. The field is dropped rather than rejected, so the echo is where she can catch the problem. In the Python SDK, `model.effort` needs `anthropic>=0.118.0`.